**Documentation Locations in the command-development skill**

Documentation Locations is a four-item list in the plugin-dev command-development skill that says where each kind of material about a Claude Code slash command belongs. The command file holds core usage, examples and inline explanations. The README holds installation, configuration and troubleshooting. Separate docs hold detailed guides, tutorials and API reference. Comments hold implementation details intended for maintainers.